While auditing a new deployment of Claude Desktop on 3P, a consultant named Ravi looks for the list of blocked MCP servers in the policy that Code sessions receive. He finds none and wonders whether the configuration failed to apply.

The absence can be expected behavior. The `deniedPluginMcpServers` configuration key is what makes the app set a `deniedMcpServers` list in the Claude Code managed settings that it supplies to a Code session. When the key is unset, or when its list is empty, the app sets no `deniedMcpServers` list at all.

To get one, the administrator adds entries to `deniedPluginMcpServers`. The app then sets a `deniedMcpServers` list holding those entries, whether or not `allowedPluginMcpServers` is set. The value must be a list of readable entries; otherwise the app sets a list whose only entry is `*`, which matches every URL.